Extended thinking is the thinking mode that Claude Haiku 4.5 supports. It is manual: the request sets `thinking.type: "enabled"` and supplies `budget_tokens`. Haiku 4.5 does not use adaptive thinking, the mode of the current lineup in which the model decides how much to think, steered by the effort parameter. The effort parameter is not supported on Haiku 4.5.

```
thinking.type: "enabled"
```